Ordinary chat works through Dmitri's home-built gateway, which converts Anthropic-format requests from Claude Desktop on third-party (3P) into OpenAI chat completions. Questions that need current information from the web don't work, and he can't find a field to map the search request onto.

No such field exists. `web_search_20250305` is an Anthropic server tool, meaning it's executed on the server side rather than by the desktop app, and chat completions has no equivalent. A gateway that translates between API formats has to handle it explicitly, which is a form of gateway-side search. Dmitri's translation layer needs to do two things:

1. Run the search when the model requests it.
2. Emit `server_tool_use` and `web_search_tool_result` blocks in the response.

He can ask his account team for a reference implementation. Since the gateway runs the search, the search key stays there and never reaches end-user devices.